`x-amz-security-token` is the header that carries the AWS session token in Anthropic's example request for List Memory Versions, the beta Claude API endpoint on Amazon Bedrock that returns a memory store's version history. The header is sent in addition to AWS Signature Version 4 (SigV4) signing, which uses the access key ID and secret access key:

```bash
--aws-sigv4 "aws:amz:$AWS_REGION:bedrock" \
--user "$AWS_ACCESS_KEY_ID:$AWS_SECRET_ACCESS_KEY" \
-H "x-amz-security-token: $AWS_SESSION_TOKEN"
```

Its value comes from the shell variable `$AWS_SESSION_TOKEN`.